# How to build a Claude Managed Agent that opens pull requests (TypeScript)

An agent that opens pull requests needs two things: a mounted repository and GitHub MCP server access. The `github_repository` session resource supplies only files and git, so the MCP server handles the pull request itself.

**Step 1. Declare the MCP server on the agent.** The declaration carries no credentials. Add an `mcp_toolset` entry next to the `agent_toolset_20260401` toolset.

```ts
const agent = await client.beta.agents.create({
  name: 'GitHub Agent',
  model: 'claude-opus-5-6',
  mcp_servers: [
    { type: 'url', name: 'github', url: 'https://api.githubcopilot.com/mcp/' },
  ],
  tools: [
    {
      type: 'agent_toolset_20260401',
      default_config: { enabled: true, permission_policy: { type: 'auto' } },
      configs: [
        { name: 'web_fetch', enabled: false },
        { name: 'web_search', enabled: false },
      ],
    },
    { type: 'mcp_toolset', mcp_server_name: 'github' },
  ],
});
```

**Step 2. Start the session with a vault and the repository.** The vault named in `vault_ids` stores the GitHub MCP OAuth credential. The `authorization_token` is a different secret, namely the token used to clone the repository.

```ts
const session = await client.beta.sessions.create({
  agent: agent.id,
  environment_id: envId,
  vault_ids: [vaultId],
  resources: [
    {
      type: 'github_repository',
      url: 'https://github.com/owner/repo',
      authorization_token: process.env.GITHUB_TOKEN,
      checkout: { type: 'branch', name: 'main' },
    },
  ],
});
```

**Step 3. Let the agent run the workflow.** It edits files in the mounted repository first. Next it pushes a branch from `bash`, and a git proxy on Anthropic's side authenticates that push with `authorization_token`. Finally it calls the MCP `create_pull_request` tool, which authenticates through the vault.

When the token is a fine-grained Personal Access Token, grant it `Contents: Read and write`. A token with only `Contents: Read` can clone and nothing more.